**None of the servers I defined for my team show up in `claude mcp list`. I'm new to administering Claude Code, so what did I break?**

If you deployed those MCP servers through `managed-mcp.json`, the file that fixes an organization's server set, look at the `MCP config diagnostics` section. When the file's servers are missing from `claude mcp list` and the diagnostics report errors for the enterprise config, those errors are what you need to correct.

There are two steps: fix the errors listed, then ask the user to restart Claude Code. This symptom is distinct from the case where a user's own servers keep appearing, which indicates that Claude Code isn't reading the file at all.